Lena is midway through a long working session with Claude when she notices a typo in the pattern of one of her warning rules. She fixes the file and then hesitates, unsure whether she has to close everything and start again for the fix to count.

She doesn't. With the hookify plugin from Anthropic's claude-plugins-official repository, changes to rule files take effect immediately. The footer that the `/hookify:list` command adds to its output ends with this reminder:

```
**Remember**: Changes take effect immediately - no restart needed
```

The reminder follows the footer's instructions for modifying, disabling, enabling, deleting and creating rules. The plugin's README makes a similar statement about new rules: they take effect on the very next tool use.